**Do I have to snapshot the sandbox myself between turns, the way I would with my own containers?**

Claude Managed Agents (beta) handles that step. Whenever a session goes idle, the service checkpoints its sandbox, and the checkpoint holds the full state: the filesystem, the installed packages, and any files the agent created. That state is preserved for the session's next turn.

The checkpoint has a limit that your own snapshots might not have. Sandbox state is preserved for 30 days after the sandbox is created, and activity doesn't extend that. Past the 30 days, the files and installed tools are unrecoverable. You can still resume the session with a `user.message` event, but it starts from a fresh sandbox.